**Q: We just rolled out Claude Desktop through our LLM gateway. When someone switches to Auto mode, who actually decides whether an action is too risky?**

By default, the model provider behind your gateway decides. Auto mode in Claude Desktop runs a safety check on Claude's actions and blocks any that the check judges risky. When Claude Desktop is deployed on an LLM gateway, that review is done by the provider your gateway forwards requests to, and the provider's decision on each individual action is called a verdict. Claude Code also has its own built-in safety check that can step in, but it's temporary and shouldn't be what you plan around.